# The path of a Claude Tag channel request

Claude Tag is Claude working inside Slack. A request in a channel can come from a person typing a message or from a schedule firing, and both kinds travel the same route. In an Anthropic-hosted environment that route has three checkpoints.

**The sandbox.** The work runs in an isolated sandbox. The credentials your organization provisions for Claude Tag aren't placed in it.

**Agent Proxy.** Outbound calls leave the sandbox through Agent Proxy, the network layer between the sandbox and any external host. It has two jobs. The first is filtering: a request is blocked unless at least one of three things allows it, namely a credential's allowed websites, an allowed domain, or the environment's network access level. The second is authentication: when a request matches a rule, Agent Proxy fetches the credential from a separate credential store and injects it at request time, at the boundary outside the sandbox. The proxy itself isn't where credentials are kept.

One class of traffic takes a different exit. GitHub API requests and git operations go through a separate GitHub proxy instead of Agent Proxy.

**Your systems.** A credentialed request arrives at its destination, such as an issue tracker, a data warehouse, a monitoring tool or any HTTP API, under the agent's own account. In channels Claude acts under its own service accounts, so whatever it does in a connected tool is attributable to those accounts. The results then post back in the Slack thread, as Claude.